**A 404 when setting up a Slack channel for Claude Tag**

Status 404 is the answer a Claude API caller gets when a Slack channel does not pass the check that precedes Claude Tag setup. An archived channel fails it, as does a channel outside the workspace or one that Claude's Slack app cannot see. The app makes this confirmation with Slack before the channel is set up by the beta Organization endpoint Set Up Slack Channel:

```
POST /v1/organizations/claude_tag/slack_channels
```